**Which credential authenticates model requests after a gateway sign-in**

A developer may have logged in to claude.ai earlier or have Anthropic profiles set up, yet neither authenticates model requests once Claude Code is signed in to a Claude apps gateway with `/login`. Claude Code uses one sign-in at a time. In such sessions, the credential sent with model requests is the gateway token, obtained through the organization's SSO.